Ingrid, a backend developer, scrolls through the permission choices on her phone looking for the Bypass permissions option, and she can't find it. She also notices that the list differs between two of her sessions.

Both observations are expected in the Claude mobile app. The Claude Code permission modes on offer depend on the kind of session:

| Session | Where it runs | Modes offered in the app |
| :- | :- | :- |
| Cloud session | Cloud infrastructure, Anthropic-managed by default | Accept edits, Plan, Auto |
| Remote Control session | Her own computer | Manual, Accept edits, Plan, Auto |

Manual appears only in the Remote Control list. Bypass permissions can't be selected from the app for either kind of session, so Ingrid chooses among the listed modes. Whether Auto is available has its own conditions, and not every model supports it.